Every rolling deploy in Mei's cluster stops old containers by sending `SIGTERM`. She is preparing the machines that run Claude Code tasks and is trying to calculate each container's stop time in advance, so the worker can wind down on schedule.

That calculation is unnecessary. In Claude Code self-hosted environments, in public beta on Team and Enterprise plans and off by default, the way infrastructure stops a runner (the process that executes sessions) decides whether the `--retire-at` flag is needed. A kill that delivers `SIGTERM` needs no flag, because the runner drains when it receives the signal. If Mei sets `--defer-shutdown-max-min`, the runner instead keeps serving the sessions it already holds.

`--retire-at` is meant for other cases: hosts destroyed at a known wall-clock time without a signal, or with a grace period too short to drain.